Before approving a new tool, an agency's operations lead asks what comes in the package. Her team builds phone agents for clients on Synthflow, an AI voice-agent platform, and a colleague has proposed adding its Claude plugin.

Alongside the connection to Synthflow's hosted MCP server, the Synthflow plugin for Claude ships two skills and one extra connector. The first skill, call-review, audits an agent's recent calls for unresolved outcomes, repetition, dropout and compliance risks. The second, prompt-review, checks a voice-agent prompt before deployment for contradictions, missing context, tool/action alignment and escalation gaps. The connector is docs-search, which lets Claude look up Synthflow setup and features without signing in. For her team, prompt-review fits the stage before an agent goes live, and call-review fits the stage after it has taken calls.